**Should I spell out the exact file and line when I ask Claude Code for a fix?**

I've been writing prompts like "Open `userService.ts`, find the `validate` function, add a null check on line 42." That seems precise, so isn't it the best approach?

**Answer:** Prescribing the steps is the weaker habit. Claude Code can explore your codebase on its own, so tell it what you want and why, and leave it to work out where the change belongs. A better prompt for the same bug is:

> "Users with no email are crashing the validation step. Make it handle that gracefully and add a test."

This version describes the problem and the result you're after. The step-by-step version dictates one edit on one line and never explains what is going wrong for users.